**Everything succeeded, yet earlier reasoning was never read**

A conversation with `claude-haiku-5-5` moves to another account, switches models, runs as a batch item, or uses `"drop_block"`, and the Claude API returns no error even though reasoning was lost. Code that simply omits thinking from its requests loses reasoning just as quietly. For that last cause the only check is inspecting your request bodies for `thinking` blocks. The other four become visible as entries once requests carry the beta value `thinking-binding-controls-2026-08-01` in the `anthropic-beta` header.